**Finding Claude Code sessions that started without the organization's hook**

Sessions can begin without a hook delivered from the Enterprise Admin Console for more than one reason. Versions older than 2.1.336 ignore console hooks, and on newer versions the computer may not accept the organization's commands. To find these sessions in the OpenTelemetry collector, take every `session.id` that logged `managed_settings_resolved` with `managed_settings.trigger` equal to `startup`, and remove those that also logged `hook_registered` for the hook. Sorting the remainder by `service.version` separates the old versions. Those send no `host.name`, which leaves `process.owner` or `enduser.id` for tracing them.